Some questions about an internal plugin span a whole organization. When the plugin, a package of pieces such as skills or an MCP connector, has been rolled out to that organization's users of Claude Code, Anthropic's command-line coding tool, the data that answers those organization-wide questions comes from OpenTelemetry events. A plugin used internally on claude.ai is a separate case, with figures shown on the plugin's page there.